Claude Duet, Anthropic's proactive agent app designed around Claude Opus 5.5, accepts tasks of all shapes, according to Anthropic. At the simple end is administrative work such as scheduling meetings. More complex tasks include building dashboards with dozens of tools, creating financial or sales forecasts, prototyping, and building web apps.